Converting an image to another format, re-encoding it, taking a screenshot of it, or running it through a metadata stripper removes its Content Credential. That credential is the signed C2PA manifest found on supported media from Claude's code execution tool when downloaded via the Files API on the Claude API. A file with no credential may thus still have been produced with Claude. To verify a credential that is present, inspect the file with any C2PA-compatible tool, one example being the open-source c2patool command-line utility.